**How Connection choices limit authentication options**

The option picked under **Users connect to different URLs** in the Connection step of the Claude Connectors Directory developer portal narrows what's available later. Picking **Multiple URLs** rules out a custom connection. Picking **URL pattern** rules out the arrangement in which the author types an OAuth client ID and secret into the Authentication step for Anthropic to hold, known as Anthropic-held client credentials.